Hand-written HTTP wrappers have piled up at a parking-payments company, where PHP, Go and Python services each set up Claude project areas in their own way. A developer wants to delete the wrappers and wonders whether a special admin client is needed.

The Anthropic SDKs expose the Admin API's workspace endpoints on the regular client. In Python, a plain `anthropic.Anthropic()` works when `ANTHROPIC_API_KEY` holds an Admin API key. A key scoped to a single workspace won't work.

```python
import anthropic

client = anthropic.Anthropic()

workspace = client.organization.workspaces.create(name="Production")
for existing in client.organization.workspaces.list(limit=10, include_archived=False):
    print(f"{existing.id}: {existing.name}")
```

The `.archive()` method takes a workspace ID and is irreversible. The namespace is spelled differently by language:

| SDK | Namespace |
|---|---|
| Python | `client.organization.workspaces` |
| PHP | `$client->organization->workspaces` |
| Java, Rust | `client.organization().workspaces()` |
| Go, C# | `client.Organization.Workspaces` |